A coffee kiosk's customers pay at the counter, so there is no wait between sale and payment. Its owner wants a cash forecast with a sensible range of uncertainty.

In Anthropic's Small Business plugin, the cash-flow-snapshot skill computes a confidence band by dividing the standard deviation by the mean payment lag. Its `gotchas.md` file notes that this breaks when the mean lag is 0, as with immediate-payment customers like Square POS. The result is a divide-by-zero error or an infinite band.

The skill's rule is that if the mean lag is ≤ 1 day, `band_pct` is set to 5% and the division is not attempted. The 5% figure reflects low variance and near-immediate settlement. The rule covers any mean lag up to and including 1 day, not only a lag of exactly zero.